Imagine a service whose Claude API requests should all name the same workspace in a header. In the Anthropic C# SDK, the setup happens where the client is built: import `Anthropic.Core`, create the options, and hand them to the constructor. Each later `Messages.Create` call then carries `anthropic-workspace-id`, thanks to `ClientOptions.ExtraHeaders`.

```csharp
using System.Collections.Generic;
using Anthropic;
using Anthropic.Core;
using Anthropic.Models.Messages;

AnthropicClient client = new(new ClientOptions
{
    ExtraHeaders = new Dictionary<string, string> { ["anthropic-workspace-id"] = "wrkspc_..." },
});

var message = await client.Messages.Create(new MessageCreateParams
{
    Model = "claude-opus-5-6",
    MaxTokens = 1024,
    Messages = [new UserMessageParam { Content = "Hello" }],
});
```